**BrightHire's described data compared with its tool names**

The Claude marketplace listing for BrightHire presents its coverage in two ways: a prose description of the hiring data that BrightHire retrieves and analyzes, and a list of 11 tool names. The listing gives the tools by name alone, so the pairings below rest on shared wording and are not a mapping that the listing states.

| Data named in the description | Tool names with similar wording |
|---|---|
| Scheduled interview context and prep materials | `get_scheduled_interviews`, `get_interview_context` |
| AI-generated notes and post-interview summaries | `get_call_ai_notes`, `get_interview_summary` |
| Interviewer scorecards and candidate assessments from the user's ATS | `get_scorecards`, `get_candidate_summary` |
| Structured interview guides with questions and competencies | `get_interview_guide` |
| Job descriptions for open positions | `get_job_description` |

ATS in the third row means applicant tracking system. According to the listing, the scorecards and assessments come from the user's own ATS, and Greenhouse is the example it gives.

The table accounts for eight of the 11 tools. The other three are `search`, `get_transcripts` and `get_coaching_report`. Neither transcripts nor coaching reports are mentioned in the prose description, so these two appear only in the tool list. The name `search` has no data category of its own, and it is also the single tool whose name does not begin with `get_`.